The `performance-insights` skill in Anthropic's anthropics/commerce-agents repository tells the merchant agent to check candidate causes of a movement against tool data for the same dates. Candidates include campaign windows, stockouts or sell-outs, and price moves applied or pending. Something is called the cause only when its timing lines up and the movement sits in the segment it would affect. In any other case the agent reports a correlation and names the read that would settle it.